A strategy consultant inherits a process slide and, reading its XML, wants to know which elements are the pointed step markers and which are plain boxes or lines.

One attribute answers this. In PowerPoint's OOXML format, the form of a shape is set by the `prst` value of `<a:prstGeom>`, which wraps an empty `<a:avLst/>`:

```xml
<a:prstGeom prst="chevron">
  <a:avLst/>
</a:prstGeom>
```

The PowerPoint XML Reference in the Pitch Agent plugin's pitch-deck skill, published in anthropics/financial-services on GitHub, uses `prst="chevron"` for a chevron and `prst="downArrow"` for a down arrow. It uses `prst="rect"` for three things: rectangles, text boxes and pictures. A straight connector gets `prst="line"`. She can therefore pick out the step markers by searching for `chevron`, while `rect` alone will not separate a picture from a text box. The reference intends these patterns for reading and targeted edits; new shapes should come from python-pptx.